Create a plugin, in the Claude Platform Plugins API, is checked by repeating it. If the request ended in a `5xx`, lost its response, or returned an error that might follow your own retry, send the same create again. A marketplace normally holds only one plugin with a given name, so the response to the second request tells you about the first. Success means the first attempt almost certainly stored nothing, while `409 plugin_name_taken` leads you to inspect the plugin that has the name.